Deepa, a developer who set up Claude for her brother's catering company, is reading through how the month-end close talks to his Zoho Books account. She notices one identifier going into each request and wonders where it comes from and whether it has to be looked up every time. It is `organization_id`. The Zoho Books reference of the month-end-prep skill, in Anthropic's Small Business plugin, says every Zoho Books connector call takes it. Claude is told to fetch it once and reuse it for the rest of the close. Two tools provide it: `list_organizations`, or `get_organization`, which also returns the locale fields. So the invoice, expense and bank account reads for the caterer all carry the same `organization_id`, obtained a single time at the start.